"I'm feeling nervous about this call" is a perfectly usable first sentence for someone who is anxious about asking for help. Many people share that nervousness. How fast the conversation moves and how deep it goes are up to the person who reached out, and nobody is pressed to disclose things before being ready. That is how crisis helplines, such as those in Claude's crisis support resources, treat a hesitant caller.